Users who had MCP servers in Claude Desktop could import them into Claude Code, Anthropic's agentic coding tool for the terminal, with a single command. Those who preferred to supply MCP servers as JSON strings had a second command for that purpose. Release 0.2.36 introduced the pair, shown here in the same order:

```bash
claude mcp add-from-claude-desktop
claude mcp add-json <n> <json>
```